**SWE-bench Pro and DeepResearch Bench II: prompt caching results**

Prompt caching, which bills repeated context at a discounted rate, was priced by Anthropic on two benchmarks. On SWE-bench Pro at default effort, uncached tasks cost 3.3 times as much on Claude Opus 5.5 and 3.1 times as much on Claude Sonnet 5.5. On DeepResearch Bench II, cost per task fell from $40.58 to $5.64 USD on Claude Fable 5.1 and from $5.13 to $1.05 USD on Claude Sonnet 5.5, with 89% to 93% of input tokens read from cache. The figures are internal and directional.